# Briefing: where keys and user details go in Zoom Virtual Agent web code

The partner-built Zoom plugin for Claude, kept in the GitHub repository anthropics/knowledge-work-plugins, includes a Virtual Agent web example called "Campaign and Entry Patterns". This briefing covers where that example places the API key and the user's details, and when it permits an entry ID.

**API key on the script tag.** In the Campaign-First Pattern, the tag that loads the web SDK also carries the key, in an attribute named `data-apikey`:

```html
<script data-apikey="YOUR_API_KEY" src="https://us01ccistatic.zoom.us/us01cci/web-sdk/zcc-sdk.js"></script>
```

**API key and user details in a configuration object.** The Runtime User Context Refresh example assigns an object to `window.zoomCampaignSdkConfig`:

```javascript
window.zoomCampaignSdkConfig = {
  env: 'us01',
  apikey: 'YOUR_API_KEY',
  firstName: 'Ada',
  email: 'ada@example.com'
};
```

Here the key sits in a field spelled `apikey`, all in lowercase, next to `env`, which is set to `'us01'`. The remaining two fields describe the user: `firstName` and `email`. Their values are samples, and `YOUR_API_KEY` stands in for a real key in both snippets. Note that the configuration object, `window.zoomCampaignSdkConfig`, has a different name from the SDK object whose methods the example calls, `window.zoomCampaignSdk`.

**Pre-chat data and entry ID.** The plugin's Entry ID Fallback Pattern restricts entry IDs to one situation. An entry ID should be used only when the flow requires pre-chat data collection and campaign configuration cannot handle that collection. A flow whose pre-chat needs fit within campaign configuration falls outside that condition.